**Making a button run an action in the email agent**

Components shown in the chat of the anthropics/claude-agent-sdk-demos email agent can contain interactive elements. Suppose a user clicks a spending category and the chart should respond by running an action for that category. In the specified TypeScript and React design, the button's click handler passes the action's name together with its parameters to a function the component received as a prop. That prop is `onAction`, and the call looks like this:

```typescript
onAction('filter_by_category', { category });
```